A junior litigator drafts a sentence that makes two points, "the log must describe each document and withhold only materials prepared in anticipation of litigation", and backs it with a single case. Is one authority enough? The privilege-log-review skill in Anthropic's claude-for-legal repository (litigation-legal plugin) holds that it is enough only if the pinpoint cite, the specific passage cited, supports the whole proposition.

When one rule or case is cited for a multi-part proposition, the skill tells Claude to verify that the pinpoint covers every element. If it covers only one, the cite is split or the proposition is narrowed.

The skill's reason concerns the other side. A cite that backs only part of a privilege position gets the position rejected once opposing counsel reads it and points out that it doesn't reach the contested element.